**Q: My Linux host passed the version checks for the OpenShell quickstart for Claude Managed Agents, yet the sandbox refuses to start at the first session. What could I be missing?**

One cause to check is Landlock, a kernel feature that this anthropics/claude-quickstarts demo needs on Linux. Nothing in the walkthrough tests for it up front. The quickstart's `policy.yaml` sets `hard_requirement`, so on a kernel that cannot enforce Landlock the NVIDIA OpenShell sandbox refuses to start when you run the first session in step 6. The fix is a kernel with Landlock on. Do not switch the setting to `best_effort` to get past the failure, because `best_effort` starts the sandbox with no filesystem rules at all.